Claude's request is the authorization request that Claude sends to your authorization server when someone adds your connector. In sign-up from a connector, part of the signing in with Claude beta on Claude Platform, it supplies the `redirect_uri` and `state` for redirects that report an outcome, including `error=access_denied` and `error=server_error`. Two situations break that pattern. If the `state` coming back from your own sign-in request to `auth.claude.com` is unmatched, or `iss` is missing or wrong, the browser goes to your own error page. If you saved Claude's request more than 30 minutes earlier, you send no redirect.